**I copied Anthropic's haiku cURL sample for Claude and `jq '.stop_reason'` choked on the output. It worked fine on the capital-of-France sample. What's different?**

The haiku request includes `"stream": true`. That field tells the Claude Messages API to answer with a stream of Server-Sent Events (SSE), made of `event:` and `data:` lines, in place of the single JSON object your filter expects. The body looks like this:

```json
{
  "model": "claude-opus-5-6",
  "max_tokens": 64000,
  "stream": true,
  "messages": [{"role": "user", "content": "Write a haiku"}]
}
```

The two samples also differ in `max_tokens`: the streaming one uses 64000 and the non-streaming one uses 16000, both with `claude-opus-5-6`. In a stream, the stop reason arrives in the `message_delta` event, under `delta.stop_reason`.